A car-rental company's engineer maintains a runbook that pairs each data handling statement with the exact call it covers. He has just replaced a hand-written chat trimmer in the roadside support bot with automatic summarizing on the Claude API, and he must record which route the new statement describes.

The feature is threshold compaction, a beta capability that condenses older context when a token threshold is reached. Its data handling status applies to one endpoint: `/v1/messages` used with `context_management`. For that call, the feature is eligible for zero data retention, subject to restrictions on Covered Models, and it is not HIPAA eligible.

His runbook entry should name both the path and the parameter. A matching request sends the `compact-2026-01-12` beta header and places a `compact_20260112` edit in `context_management.edits`.